To save time, a food bank's developer copied a sentence from the volunteer help page into the summary of Claude's workbook instructions: "You can use this to process Excel files." A teammate suggests rewriting it as "I can help you process Excel files."

Neither wording suits an Agent Skill, a folder whose `SKILL.md` file gives Claude instructions and a `description` field for discovery. The description is injected into the system prompt, and an inconsistent point of view there can cause discovery problems. It is therefore always written in third person. The help-page sentence is second person and the teammate's version is first person, so both are to be avoided. The good form drops "I" and "you" and starts with what the Skill does:

```yaml
description: Processes Excel files and generates reports
```

The developer then adds a clause saying when to use the Skill, also in third person.